**Changing only the model ID breaks an A/B/C classifier**

Swapping `claude-opus-4-5-20251101` for `claude-opus-5-6` in a request that ends with an `assistant` message yields a 400 error, so more edits are needed. Drop that message, and put a request for just the letter in the `system` field. A `max_tokens` of `1` must grow to cover the entire response. Thinking is always on for Claude Opus 5.6, and its thinking tokens count toward the limit, as on models where thinking is on by default. The letter then comes from the `text` block. Together these edits migrate a prefill in the Claude Messages API.